An operations lead at a crypto foundation receives a request list from the outside auditors and has to work out which TRES Finance exports to send.

According to the tres-report-advisor skill in the TRES Finance plugin for Claude Code, auditors typically want four reports. Asset Roll Forward (`ASSET_ROLL_FORWARD`) covers quantity movement. Cost Basis Roll Forward (`COST_BASIS_ROLL_FORWARD`) covers cost basis movement. Ledger Reconciliation (`RECONCILIATION_LEDGER`) is the full reconciliation package. Organization Wallets (`INTERNAL_ACCOUNTS`), the wallet and account inventory, serves as the wallet registry.

The skill does not send all four by default. It tells Claude to recommend the combination that fits the specific ask. If the auditors asked only for a list of wallets and for quantity movement, Organization Wallets and Asset Roll Forward are the matching pair.